Having inherited two Claude Platform workspaces for a landscaping-quote generator, a developer can't tell whose people look at safety findings in each. One was just created on storage that Anthropic manages. The other was configured for the company's own storage and reviewers.

The setup gives the answer. A new workspace on Anthropic-managed storage has Anthropic Human Review on by default, meaning a small, specialized Anthropic team can review what automated safety monitoring finds. Unless somebody turned it off, the first workspace works this way.

The second one uses Enterprise Frontier Safeguards (EFS), the option for bringing your own storage and doing your own review. EFS workspaces always have Anthropic Human Review off. There, the landscaping company's own team gets a Safety Case to review instead of Anthropic's team.